When moving Claude API traffic to run through a Google Cloud project with Anthropic still operating the service, a developer has to account for a changed URL. The body format carries over, as do streaming, the response format, and two headers, `anthropic-version` and `anthropic-beta`. This pairing of a different URL with the Claude API's own formats describes Claude Models on Google Cloud (Anthropic managed).